**Should I put a dummy value in `refresh_token` when the provider doesn't issue one?**

*The MCP server I'm connecting to Claude Managed Agents gave me a short-lived access token and nothing else.*

Don't fake it. Leave the whole `refresh` block out of the `mcp_oauth` vault credential:

```json
"auth": {
  "type": "mcp_oauth",
  "mcp_server_url": "https://mcp.notion.com/mcp",
  "access_token": "<current access token>",
  "expires_at": "2026-04-02T14:00:00Z"
}
```

Be aware of the limit this brings. The `refresh` block is what lets Anthropic renew the token automatically, so a credential without it works only until the access token expires. After that, the agent loses access to the MCP server.